**Questions and answers on the MCP TypeScript SDK v1-to-v2 codemod**

These answers follow the Node/TypeScript MCP Server Implementation Guide (SDK v2), part of the mcp-builder skill in the anthropics/skills repository. MCP is the Model Context Protocol.

*What upgrades a server written for `@modelcontextprotocol/sdk`?*
An official codemod, which is an automated code rewriter. It is run at the package root as `npx @modelcontextprotocol/codemod@latest v1-to-v2 .`, and the developer then fixes whatever it marks.

*Which parts of the project does it change?*
Handler context access, registration calls, imports and `package.json` are all rewritten.

*Can it convert everything?*
Some code cannot be rewritten safely. Those spots are tagged `@mcp-codemod-error`, and `grep -rn '@mcp-codemod-error' .` locates them. The guide follows that search with `npx tsc --noEmit`.

*What should `package.json` contain afterward?*
According to the guide's quality checklist, a v2 server depends on `@modelcontextprotocol/server`, and not on `@modelcontextprotocol/sdk`. It also depends on `zod` at `^4.2.0` or later, and the developer is told to check the `zod` version after the codemod has run.

*Which imports must be gone?*
No file should import from `@modelcontextprotocol/sdk/...` or from `zod/v3`. The v2 forms look like this:

```typescript
import { McpServer } from "@modelcontextprotocol/server";
import * as z from "zod/v4";
```

*What is left once `zod` has been checked?*
The project's formatter and its tests are run next.

*Where is the complete migration documentation?*
It is published at `https://ts.sdk.modelcontextprotocol.io/v2/migration/upgrade-to-v2.md`.